**Letter to a colleague back from leave (example, November 24, 2025)**

Welcome back. You left in early September, so here is what changed on Claude Platform that affects our work.

Your summarizer script will fail if you run it. It calls Claude Sonnet 3.5, and those models were retired on October 28, after which every request to them returned an error.

Your bookmarks are out of date as well. On September 16, the Anthropic Help Center at support.anthropic.com became the Claude Help Center at support.claude.com, and Anthropic Docs at docs.anthropic.com became Claude Docs at docs.claude.com. The docs then moved again on November 19 to a new platform at platform.claude.com/docs, next to the Claude Console for a unified developer experience, with docs.claude.com set to redirect there.

You will like Agent Skills, folders of instructions, scripts, and resources that launched in beta on October 16. Anthropic supplied prebuilt ones for PDF, Word (.docx), Excel (.xlsx), and PowerPoint (.pptx) files. We can also upload custom Skills through the Skills API's `/v1/skills` endpoints to capture domain expertise and our own workflows. Either kind needs the code execution tool enabled.

For the Azure client, Claude in Microsoft Foundry launched on November 18 with Agent Skills included. Tool use, extended thinking, PDF support, the Files API, and prompt caching (5-minute and 1-hour) were accessible there too.

Two notes on the other clouds. Amazon Bedrock and Vertex AI got global endpoint pricing on September 29, which left Claude API pricing untouched. Since November 21, search result content blocks have been available on Amazon Bedrock with no beta header required.